The Hive plugin for Claude, according to its listing in the Claude marketplace, handles access in two ways. It authenticates through the user's own Hive account, and it respects the permissions that already exist in that user's Hive workspace. The listing words it this way: "Hive respects your existing workspace permissions and authenticates through your Hive account."